# What compaction does on the Claude API

A conversation or agent task that runs long enough will approach the limit of its context window. Compaction is the Claude API feature that addresses this. Claude writes a summary of the older turns on the server, and that summary takes their place. Because the summarizing happens server-side, the developer writes no summarization code.

Two benefits follow. The work continues inside the context window, and the active context stays small. The second benefit matters independently of the first, because response quality degrades as a conversation grows.

## Two server-side kinds

The Claude API offers compaction on demand and compaction at a token threshold. Both are in beta, and they have separate beta headers. They differ chiefly in who picks the moment.

**Compaction on demand** leaves timing to the developer, who triggers it by sending a request. The application contains a compaction loop, which is code that asks for the summary and swaps it in. The summary comes back as a block, and on later requests that block goes first in `messages`, standing in for the messages it summarizes.

**Compaction at a token threshold** leaves timing to the API. The developer adds one parameter to ordinary requests and sets a trigger, and compaction happens once input tokens reach it. The application appends the response the way it always does, and the API drops whatever preceded the compaction block.

The rewrite of history therefore happens in different places: the application performs the swap under on-demand compaction, while the API discards the old content under threshold compaction. On-demand compaction covers more of the common use cases and is the kind to use wherever it is available.